**We're building a small ops view for Claude Managed Agents. Which Python calls give us the sessions, plus status and usage for one of them?**

Two methods on `client.beta.sessions` in the Anthropic Python SDK cover this. `client.beta.sessions.list()` lists sessions. `client.beta.sessions.retrieve` takes a `session_id` and fetches the details of that one session, including `session.status` and `session.usage`:

```python
import anthropic

client = anthropic.Anthropic()

sessions = client.beta.sessions.list()

session = client.beta.sessions.retrieve(session_id="sesn_011CZxAbc123Def456")
print(session.status, session.usage)
```

Session IDs have the form `sesn_...`, and you get one as `session.id` when you create a session. Both methods sit in the SDK's beta namespace, so the calls start with `client.beta`.